**Q: Why do the volume numbers in my TRES Finance rollup proposal report all start with a tilde? Are they guesses?**

They aren't guesses. In the HTML proposal report of the `tres-rollup-rules` skill, from the TRES Finance plugin for Claude Code, the column is always titled `Volume (sub-tx / tx)`. It shows the sub-transaction count and the distinct parent-transaction count that the review step validated, always prefixed with `~`, as in `~1,240 / ~310`.

The `~` sets an expectation about the "Preview matched txs" link that each candidate has to the ledger. The ledger filters behind that link can't express every rule filter exactly.